When Claude API spans arrive without the end-user identifier you sent as OpenTelemetry baggage through the Anthropic SDK, check four things. Does your organization have a HIPAA or FERPA data-handling restriction with Anthropic? If so, the API leaves the attribute unset. Does the value include an email address? Then it gets dropped. In TypeScript, is a context manager registered? Outside C#, is the W3C baggage propagator registered? These are the checks for a missing `user.id`.